**Q: What happens between someone typing @claude in GitLab and Claude doing something?**

Claude Code for GitLab CI/CD, a beta integration, is event-driven. GitLab listens for the triggers you have chosen. One example is a comment that mentions `@claude` in an issue, a merge request (MR) or a review thread.

Once triggered, the CI/CD job does three things in order. It collects context from the thread and the repository, it builds prompts from that input, and it runs Claude Code. The `@claude` mention is only one possible trigger, and it is optional to enable. The job's rules can also be set for manual runs or merge request events.